Priya maintains an internal HTTP wrapper at a logistics company. Each external call has to declare which request headers it sends and which of them may be omitted. She is adding a call that looks up details of files attached to Claude chats, and she needs to fill in that declaration.

The call is Get file metadata in the Claude Compliance API, `GET /v1/compliance/apps/chats/files/{claude_file_id}`. It lists two headers. The first is `anthropic-version`, a string, which is not marked optional; the example request sends `anthropic-version: 2026-10-21`. The second is `x-api-key`, also a string, and it is optional. The example request leaves `x-api-key` out and passes a Compliance API key as `Authorization: Bearer $ANTHROPIC_COMPLIANCE_API_KEY`. Priya has her wrapper always send `anthropic-version` and marks `x-api-key` as a header that may be omitted.